Marcus, an automation consultant, has two requests from one client. The first is simply to make a new board in Zoom. The second is to build a board from content that the client has already arranged in a structured form.

The Zoom Whiteboard MCP server has a tool for each. `create_a_whiteboard` creates a whiteboard, which matches the first request. `create_a_whiteboard_by_script` creates a whiteboard using scripted content or structured input, which matches the second.

Both carry a caution in the Whiteboard MCP guide of the Zoom plugin, a partner-built plugin in Anthropic's knowledge-work-plugins repository. The guide lists each as "Available on the Whiteboard MCP surface; validate request schema before use". The request schema is the shape of the input that a tool accepts, so Marcus checks it for each of the two tools before he sends a request to either one.